The engineering group that Fatima leads at a furniture retailer already does its work on Google's cloud. When she plans a GitHub workflow that runs Claude Code, she wants to know whether it can go through that provider.

The Claude Code Base Action (`anthropics/claude-code-base-action`), the GitHub Action for running Claude Code in workflows, has one input for each of three cloud providers, and all three use OIDC authentication. The `use_bedrock` input selects Amazon Bedrock, `use_vertex` selects Google Vertex AI, and `use_foundry` selects Microsoft Foundry.

None of them is required, and each defaults to `'false'`, so no cloud provider is in use until a workflow turns one on. For Fatima the relevant input is `use_vertex`. A team on Amazon would reach for `use_bedrock`, and one on Microsoft for `use_foundry`.